Marisol works as a travel planner for a small agency and spends most of her day moving between hotel listings, airline pages and tour operators' sites. Whenever she wants Claude's help with something on her screen, she selects the text, copies it, switches to a separate chat window and pastes it in. By afternoon she has lost track of which pasted block came from which site, and she wishes the assistant could simply be there next to whatever she has open.

The Anthropic product that fits her situation is Claude in Chrome. It brings Claude into the user's browser, where Claude works alongside any page. For Marisol, that means the help sits in the same place as the hotel listing or fare page she is reading. The Claude Help Center has a collection of five articles on the product, and "Get started with Claude in Chrome" is the one for a newcomer like her.